# Troubleshooting Guide: Zoom Team Chat App Setup

The Zoom plugin for Claude, a partner-built plugin in the `anthropics/knowledge-work-plugins` repository, lists five common setup issues in its team-chat environment setup guide. Match the symptom you see to the cause and fix that the guide assigns to it.

**Is the Bot JID missing?** The Bot JID is a chatbot credential in the format `v1abc123xyz@xmpp.zoom.us`, and it shows up only after the Chatbot feature is enabled. Go to the Features tab and toggle Chatbot ON.

**Can you not find the Secret Token?** This token verifies webhook signatures. When it cannot be found, Team Chat Subscription has not been enabled. Turn it on under Features → Surface.

**Does authorization end in an OAuth redirect error?** The redirect URL is absent from the allow list. Enter the full redirect URL in the OAuth allow lists.

**Are the scopes not appearing?** Suspect the app type. Confirm that you created a General App (OAuth) and not a Server-to-Server OAuth (S2S) app. According to the guide, Server-to-Server OAuth apps do not support the Team Chat or Chatbot features.

**Does Zoom refuse to add the app?** Some required configuration is missing. Complete every step on the Basic Info and Features pages.

The first two symptoms concern credentials that only the Chatbot API (bot-level) requires; an app built on the Team Chat API (user-level messaging) needs neither a Bot JID nor a Secret Token.